Screen reader support in the Claude Code VS Code extension improved in two ways in version 2.1.336. In VoiceOver, the announcement "Ready for your input." no longer cuts off Claude's last reply. In the new look, the extension's newer interface, an agent's state is no longer said twice.